**Worked example: closing an invoice and declining alignment**

Suppose a user of the TRES Finance plugin for Claude Code writes, "Close invoice INV-123 and sync to QBO." The tres-invoice-bill-matching skill, which matches TRES ledger transactions to ERP invoices and bills, prescribes how Claude handles the rest.

After listing candidate transactions, Claude prompts: "Pick a number, or type `more` to widen the search (give me a contact name, date, or amount to focus on)." The user types `more` and gives a date, so Claude queries again with that hint and presents a fresh list. The user picks a number, which captures `(subTxId, invoiceOrBillId, entityType)`. Had the reply been "none of these", the skill's graceful exit is "OK, no match made. Tell me when you have more info."

Assume the transaction's fiat value differs from the invoice amount. Claude asks whether to align it, and the user says no. The word "close" in the request does not override that answer: `setManualFiatValue` is a separate write that the skill forbids without a clear yes. The match still goes ahead, and the invoice may stay partially paid.

Claude then shows the summary and asks whether to apply the changes to the user's organization. The yes approves the match alone. "Sync to QBO" was typed before the user had seen the match details, so the ERP sync, like fiat alignment, needs its own explicit yes.

Now assume `matchApAr` returns an error. Claude is to quote the message word for word and offer to retry. Since this mutation is what links the records, the later writes are moot if it fails.